**Q: I saw Campfire among Anthropic's customer stories and had never heard of it. What kind of company is it, and what does it use Claude for?**

A: Campfire is a modern accounting software provider whose customers are high-growth tech companies. It uses Claude to automate complex accounting tasks and to shorten the monthly close, the work an accounting team does to finalize its books for each month. Anthropic's case study, titled "Campfire accelerates accounting with Claude," classifies Campfire as a small company in the financial services industry, located in North America. The Anthropic product it lists for Campfire is the Claude Platform.